Append-only growth is a property that the Access Transparency transparency log (beta, Anthropic's Compliance API) proves for each organization. New entries can be added only at the end, so an event cannot be inserted into history you have already verified. Verification against a checkpoint you hold (a signed statement committing to the log's entries) fails if a committed event is later deleted or rewritten in the log. It fails as well if you are served a different history from the one you were served before.